Friday afternoon, a newsroom software vendor has a brand-new organization for its employees' Claude use, and the portal reported that it copies ZDR (zero data retention) there. A developer wants to run smoke tests and finish configuring everything before the weekend.

Waiting is the right move. This is an internal organization created for Enterprise Frontier Safeguards (EFS), in beta on Claude Platform, and the copy of Legacy ZDR may not be finished. Requests sent from it before Legacy ZDR is on are retained, including smoke tests. The vendor's other organizations aren't affected.

Three configuration steps would do further damage, because each one stops the copy: setting up EFS there, setting up a customer-managed key there, and turning off Anthropic Human Review. The developer holds all of them, and the test traffic, until Legacy ZDR is on.